`Amount` and `Currency` are the two fields of `MaxListCost`, the object inside a session's `Budget` in the C# SDK for Claude Managed Agents (beta). `Currency` names the currency, such as `"USD"`. `Amount` is a quoted string that counts cents: `"2500"` in `"USD"` means $25.00, and `"500"` means $5. The budget is passed to `client.Beta.Sessions.Create` and can't be added once the session exists.

```csharp
Budget = new() { MaxListCost = new() { Amount = "500", Currency = "USD" } }, // $5
```